**The `ClaudeOrchestratorSessionsWaiting` rule definition**

`ClaudeOrchestratorSessionsWaiting` watches the pending-session metric that the orchestrator serves in a Claude Code self-hosted environment (public beta on Team and Enterprise plans). The orchestrator is the optional process that starts runners as sessions queue, so this rule is for on-demand runners only. It can be loaded without editing any namespace.

```yaml
- alert: ClaudeOrchestratorSessionsWaiting
  expr: |
    max by (namespace) (
      claude_code_self_hosted_orchestrator_pool_pending_sessions
      and on (instance)
      max_over_time(claude_code_self_hosted_orchestrator_connected[2m]) == 1
    ) > 0
  for: 10m
  labels: {severity: warning}
```

The word `pool` in the metric name refers to the environment.